# Decision guide: plugins, MCP servers and commands in Claude Code 2.1.336

Claude Code 2.1.336 (December 3, 2026) improved four places where plugins, servers and commands are managed. Some changes applied only to the VS Code extension's new look, the newer of its two interface designs.

**You want to configure a plugin through `/plugin`.** A missing Configure option is not necessarily a fault. The release stopped `/plugin` from offering Configure options when an option has one choice and that choice is already the default, unless the plugin has command hooks.

**You want to manage installed plugins in VS Code.** Use Manage plugins. In the new look, installed plugins gained a switch and one menu, and they reported when a server failed. The view also began showing the source of a marketplace that could not be added, and its load errors said where to look.

**You want to add or inspect an MCP (Model Context Protocol) server in VS Code.** Use the MCP dialogs. After the update, a plain command line pasted into the Command field was split, and the sign-in for a claude.ai connector said how it ended. A server's page in the new look showed the server's scope and address.

**You want to know which command or skill to run in VS Code.** Use the Slash commands dialog in the new look. The release gave each command a description of what it does, made `/help` open the dialog, and made `/skills` list skills first.